**Default availability of `TodoWrite` and the Task tools**

`TodoWrite`, `TaskCreate`, `TaskGet`, `TaskUpdate` and `TaskList` are Claude Code's task-tracking tools, which Claude uses to keep a written todo list. They are available by default only on Claude Opus 4.7, Claude Sonnet 4.6, Claude Haiku 4.5 and earlier models. Every other model, including a model ID that Claude Code doesn't recognize, gets them only after you opt in. This default set applies in Claude Code v2.1.268 and later, and the TypeScript Agent SDK bundles that version from v0.3.268.